**Two storage settings, one bucket. Which setting do I pick it under?** *New to Enterprise Frontier Safeguards on Claude Platform on AWS.*

Pick it under both. On the workspace's Data retention page in the Claude Console, Enterprise Frontier Safeguards (beta) has two settings that direct different data:

- **Sealed Safety Data storage** decides where Anthropic sends Sealed Safety Data, meaning prompts, responses, and model reasoning encrypted in Anthropic's format. Your team can't read it, even though it sits in your own bucket.
- **Safety Case and Transcript storage** decides where Anthropic sends Transcripts and Safety Cases. These are the ones meant for your team to read.

So if a reviewer on your team needs something readable, the second setting is the one that supplies it.